Every custom skill for Claude needs a label that people can read easily, and that label can be no longer than 64 characters. "Brand Guidelines" is a typical value. It goes in the YAML frontmatter that opens the skill's skill.md file, in a field that can't be left out, called `name`:

```yaml
name: Brand Guidelines
```